A `null` in a single metric field from the Claude Enterprise Analytics API signals an unavailable value, which differs from the zero count reported for an unused product. Code that reads fields within per-product metric objects needs to handle this case. One request that triggers it is user activity filtered by project, where the `chat_metrics` object returns `null` for `distinct_skills_used_count`.